Checking a proposed trade against mandates, restrictions and risk limits, while required documents such as MiFID II reports are generated automatically, is the job of pre-trade compliance in an advisory design from Anthropic. The Claude agents in that design are fine-tuned on specific compliance policies and deployed through Bedrock's private endpoints. Anthropic's financial services guide to building autonomous AI agents covers this as compliance and regulatory adherence built into the advisory agents themselves.